How a connector is configured, who created it, and who last updated it are three details that a Claude Enterprise admin can look up for every connector in the organization. The lookup was a beta feature as of December 9, 2026, and it was not available to HIPAA-ready organizations. Admins get the information through the Admin API and the Compliance API.